The `allowed_callers` setting on Claude's web search tool can switch off dynamic filtering, the feature in which Claude runs code to filter search results. On `web_search_20260209` and later versions, set this on the tool:

```json
"allowed_callers": ["direct"]
```

Dynamic filtering is what makes these versions ineligible by default for Legacy ZDR, EFS ZDR (ZDR means zero data retention) and HIPAA readiness.